A partner has finished a contract engagement and wants it out of the working set without losing the record. The employment-legal plugin in Anthropic's claude-for-legal repository handles this with the `close` subcommand of its matter-workspace skill, which manages one folder per client engagement:

```
/employment-legal:matter-workspace close acme-msa-2026
```

Claude is instructed to check that `matters/<slug>/` exists, then append a "Closed" entry with today's date to `matters/<slug>/history.md`, the matter's event log. Next the folder moves from `matters/<slug>/` to `matters/_archived/<slug>/`, where it stays readable but is no longer active. One step is conditional: if the matter being closed was the active one, the `Active matter:` line in the practice-level CLAUDE.md becomes `none — practice-level context only`. The skill also has Claude show what changed and confirm before writing.